**Q: I don't stream. What does the response look like after Claude's SDK refusal middleware has switched models, and can I trust `usage` as a total?**

Don't treat it as a total: `usage` on the returned message is that of the last request. For non-streaming calls, the beta client-side refusal fallback middleware retries every refusal, whether or not it carries a credit token. The message you receive begins with `fallback` blocks, one per handover between models. If the fallback list runs out, you get the final refusal unchanged.

The PHP SDK differs. It adds a `fallback` block only when the retry carried a token, and in that case it fills in `usage.iterations` too. A PHP retry without a token therefore adds no `fallback` block.